`/implement-design` is one of the commands in the Figma plugin for Claude Code. It translates Figma frames into code, and it does so using the design system of the user's own project. The plugin that provides it is listed in the Claude plugin marketplace on claude.com and connects Claude Code directly to Figma design files.

```
/implement-design
```